**Briefing: which extracted details reach which reader**

The prospect-intake skill of Claude for Financial Advisors, Anthropic's reference plugin for advisors working in Claude Cowork, extracts more from a prospect's statements than it shows back to the prospect.

For every account, the extraction schema captures five things: the account type or registration, such as 401(k), IRA or brokerage, with the custodian or provider if shown; the holdings, meaning ticker or fund name, shares or units, current value and cost basis if present; fees visible on the statement; the statement or export date; and restrictions noted, such as vesting or employer plan in-service withdrawal rules.

All of that detail goes into the Analyst Handoff, an internal document for the firm's analyst team. It appears there under Per-Account Line Items. Data Quality Flags then identifies illegible or partial scans, missing cost basis, stale dates and duplicate accounts per account or line item, and Inferred vs. Read shows which figures were inferred or came from a prior conversation. Unmarked figures count as read off a file.

The Prospect Summary, written in plain English for the prospect, uses far less:
- **Account type** appears under Accounts in Scope, without account numbers and without custodian internals beyond what identifies the account type.
- **Holdings** appear under Holdings Snapshot as a high-level view by account.
- **Values** are summed across all accounts as Total Assets Under Review.
- **Fees** do not appear at all, even though they were extracted.

Asset mix or allocation commentary and performance or return claims are also excluded from the summary, whose only purpose is to confirm what was received and understood.